**Every session I start in Claude Desktop's Code tab lands in my phone's session list. How do I stop that for new ones?**

Those sessions are connecting to Remote Control at startup. In **Settings > Code** or **Settings > Claude Code**, change the **Use Remote Control from your phone and other devices** dropdown to **Off** or **Only start new sessions**. If you have the **Connect new sessions to Remote Control** switch instead, turn it off. Should Desktop ask whether to connect new sessions, answer **Keep off**.

Once you've done that, sessions started in Desktop on this computer no longer connect automatically, even if the `remoteControlAtStartup` setting says they should. A control that already reads **Off** or **Only start new sessions** but was never changed holds no saved choice, so `remoteControlAtStartup` still decides.